Cowork in Claude Desktop gained wider folder attachment in v1.46388.3, released 2026-09-04. The release added support for attaching your home folder, Windows Documents, AppData, the macOS Library folder, and whole drives. Attaching one of these did not open everything inside it. Claude's own configuration and session data stayed off-limits, and so did certain credential and shell-startup locations, for example SSH keys, AWS and Google Cloud credentials, and bash, zsh and PowerShell profile files.